# Troubleshooting the Plugins API for Claude Enterprise

These entries cover surprises that arise when managing a Claude Enterprise organization's plugins through the Plugins API.

## A filter on `content_scan.reason` stopped matching after an upgrade

The spelling of this plugin field depends on the beta header `anthropic-beta: ce-plugins-2026-09-01`. Requests that include it receive hyphenated values, so `credential_exposure` arrives as `credential-exposure`. Certain releases of the SDK and the `ant` CLI add the header for you. Moving to a release that omits it switches the values to underscores, which breaks a filter written for hyphens. Update the filter, or have it recognize both forms.

## A list returns more results than `limit`

When the SDK or the `ant` CLI fetches further pages for you, the parameter controls how many items each page holds and does not cap the total. It is written `limit` by default, `Limit` in C# and Go, and `.limit()` in Java and Rust. Stop iterating in your own code once you have enough items.

## The inventory shows plugins that no pipeline published

This can be normal. Both members and administrators are able to add plugins in claude.ai, so `GET /v1/organizations/plugins` might list entries that your automation never created. Reconciliation code should not assume that an unfamiliar plugin is an error.

## A request was ported from the SDK to a raw HTTP client

Check the headers, since the SDK and CLI send `anthropic-version` for you and a raw client has to set it. A direct request carries `x-api-key`, holding the Enterprise Admin API key, and `anthropic-version: 2026-10-21`. If the body is JSON, it also carries `content-type: application/json`.